On Monday an administrator lets Claude read meeting transcripts so that a board secretary can draft minutes. By Tuesday nobody in the agency can complete the Microsoft sign-in from Claude, even though the tenant normally lets members approve permissions themselves.

Two permissions in the Microsoft 365 connector for Claude Desktop ignore that user-consent policy: `OnlineMeetingTranscript.Read.All`, which reads meeting transcripts, and `ChannelMessage.Read.All`. Both always require the **Grant admin consent** step in Microsoft Entra. Until that step is done, sign-in fails for every member when either permission is requested, and selecting one under **Access** on the Claude for Government Config page's **Microsoft 365** card is what makes Claude Desktop request it. The fix is for an Entra administrator to add the permission under **API permissions** on the app registration, select **Grant admin consent** and confirm.